An agent that moves to Claude Fable 5.2 or Claude Mythos 5.2 on Amazon Bedrock may depend on compaction, and Bedrock's overall beta status for that feature isn't enough assurance. Four variants have no listing in Anthropic's docs for either model on Bedrock, so a design there should not rely on them. Three are compaction modes, namely on-demand, background and keep-tail, and the fourth is the tool runner compaction helper.